`parentPlatform` is a field on a TRES Finance internal account, returned by the `internalAccount` query in the TRES MCP GraphQL API. It represents the top-level chain family rather than one individual network: the value `ethereum`, for example, covers Ethereum, Arbitrum, Polygon and others. A single wallet address whose `parentPlatform` is `ethereum` can have platform-specific settings for each L2.